**How to manage environments when a runner pool is restricted**

In the Claude Tag API (beta, Claude Enterprise organizations only), `environment_id` sets where Claude's sessions run for a Slack channel or workspace. It accepts an active environment ID (`env_`) or a self-hosted runner pool ID (`ccpool_`). A *restricted pool* is a self-hosted runner pool that only some members may use. In the steps below, "level" means the channel or workspace being configured.

1. **Read the level's stored value.** A level on a restricted pool returns that pool's `ccpool_` ID, exactly as it would for any other pool.

2. **Resend the ID if your update includes it.** Sending the same ID back to the level that stores it leaves the environment unchanged. A script that reads a level and repeats its environment in an update won't disturb it.

3. **Use the API for open pools.** Putting a level on a pool that every member may use is allowed.

4. **Hand restricted moves to an organization owner.** An owner moves a channel or workspace onto or off a restricted pool in claude.ai, where Claude Tag settings are at **Organization settings > Claude Tag**. The API refuses both directions. Putting a level on a restricted pool returns `400` with `runner_pool_restricted`. Changing or clearing the environment of a level already on one returns the same error.

5. **Expect another code during setup.** If the refused request also set the channel up, its `error_code` is `slack_channel_set_up_settings_refused` instead of `runner_pool_restricted`.

For example, a migration that points many channels at a new `env_` ID is refused for each channel that sits on a restricted pool. Collect those channels in a list and pass it to an owner.